An autonomous agent that turns GitHub issues into full-stack applications was demonstrated for AWS re:Invent 2025, built on the Claude Agent SDK and AWS Bedrock AgentCore. Its systematic approach to solving problems is written down in a prompt that says "When stuck, return to this document." That prompt is the "Debugging Guide for Autonomous Development", stored at `prompts/DEBUGGING_GUIDE.md` in anthropics/riv2025-long-horizon-coding-agent-demo. Because the repository has been archived, its README tells anyone adapting the code to treat it as a starting point and not as a production-ready template.